`.github/workflows/ant-apply.yml`, the example GitHub Actions workflow for the `ant` CLI's `ant apply`, implements half of the recommended CI setup for Claude API resources kept as files. It triggers on every push to `main` and runs `ant apply --yes .`, applying merged changes without a confirmation prompt. The other half, a plan printed for reviewers on pull requests with `ant apply --dry-run .`, is not part of that workflow and has to be set up separately.

```yaml
on:
  push:
    branches: [main]
```